Between submitting a Claude batch and reading its results, a Go program has to wait, and the status it saw at submission only updates when the batch is fetched again. A loop handles this: fetch, exit on error, stop if ended, pause 60 seconds. `batch.RequestCounts.Processing` can supply progress output along the way. In the Anthropic Go SDK's Message Batches API, the fetch is `client.Messages.Batches.Get` and the stop value is `anthropic.MessageBatchProcessingStatusEnded`.

```go
for {
    batch, err = client.Messages.Batches.Get(ctx, batch.ID, anthropic.MessageBatchGetParams{})
    if err != nil {
        log.Fatal(err)
    }
    if batch.ProcessingStatus == anthropic.MessageBatchProcessingStatusEnded {
        break
    }
    time.Sleep(60 * time.Second)
}
```